Two sibling products at a publishing-software company both run Claude on Google Cloud. The copy-editing product can offer Claude Opus 5.6 to a customer who chooses the holder of its safety data, yet the indexing product cannot. Their developers suspect a misconfiguration.

The cause is who manages each deployment. The feature involved, Enterprise Frontier Safeguards (EFS), keeps eligible customers' safety data in a bucket held by the vendor or the customer, and for customer traffic it is in beta on the Messages API. Claude Models on Google Cloud (Anthropic managed) shares the Claude API's list of 16 models, which includes Claude Opus 5.6. Claude Models on Google Cloud (Google managed) supports only Claude Fable 5.2, Claude Fable 5.1 and Claude Fable 5.

The indexing product is Google managed, so its EFS traffic needs one of those Fable models. Offering EFS on either takes Anthropic's approval.